**Why Claude stays idle in Slack after the balance is fixed**

A Slack thread where Claude stopped over billing remains quiet even after the admin has fixed the organization's balance. The step that gets it moving is a mention of Claude in that very thread, and the new attempt carries on with the conversation and context the thread already holds. Claude Tag works this way because enabling or purchasing usage credits in claude.ai makes a retry possible without triggering one.